**I'd like to read and cite the paper behind the scientific-problem-selection skill in Anthropic's bio-research plugin. What's the full reference?**

The skill's foundational reference is a 2024 paper by M.A. Fischbach and C.T. Walsh titled "Problem choice and decision trees in science and engineering." It was published in the journal *Cell*, volume 187, pages 1828-1833. The skill gives the citation as follows: Fischbach, M.A., & Walsh, C.T. (2024). "Problem choice and decision trees in science and engineering." *Cell*, 187, 1828-1833. The skill, kept in Anthropic's knowledge-work-plugins GitHub repository, describes itself as a conversational framework for systematic scientific problem selection based on that paper.